**What's the lookup order for AWS credentials in the Claude Platform on AWS client? Just the list, please.**

The client follows the standard AWS precedence chain, from highest priority to lowest:

1. Explicit constructor arguments.
2. The environment variables `AWS_ACCESS_KEY_ID`, `AWS_SECRET_ACCESS_KEY` and `AWS_SESSION_TOKEN`.
3. The shared profile.
4. An assumed role or instance metadata.

Earlier entries take precedence over later ones. Credentials passed to the constructor beat exported variables, exported variables beat the shared profile, and a role or instance metadata comes last. The resolved credentials are used for SigV4, the AWS request signing that Claude Platform on AWS uses. The AWS region and workspace ID are separate required values, and neither has a default.